Lena and her co-founder run a river cleanup charity with one part-time employee. They assumed team software plans were built for bigger groups, so they never looked at Claude's charity rate.

Claude for nonprofits works for organizations with fewer than five employees. The Team plan at nonprofit pricing has a minimum of 2 seats, so a staff of three qualifies on size. Lena verifies the charity's status through a short form from Goodstack, Anthropic's verification partner, which takes 2–3 minutes for Team plans.

A friend of hers who runs a charity alone has another option: individual users can access Claude Pro at $20/month. Nonprofit pricing itself is offered on the Team and Enterprise plans. Both of them can get started with the AI fluency for nonprofits course and the use case library.